**Feeding a research assistant from in-house and web material**

A research assistant on Claude Platform might combine passages from its own index with web content. The passages become citable, just like web search results, when passed with a source and title as search results content blocks. Current web information comes from the server-side web search tool, while whole pages and PDFs at known URLs come from the server-side web fetch tool. Allowing or blocking particular sites for both tools is done with web domain restrictions. Having code that Claude writes and runs trim the material ahead of the context window is dynamic filtering.